`settings.local.json` takes priority over `settings.json` in Claude Code, and both of those files override the user-level `~/.claude/settings.json`. When the same key appears in more than one of the three, the order from strongest to weakest is `settings.local.json`, then `settings.json`, then `~/.claude/settings.json`. As a result, a key set in the local file makes the matching value in `settings.json` appear to be ignored.